**We build our own AI features but also buy AI tools from vendors. Am I right that the ai-governance-legal setup lets us be recorded as both?**

Yes. In the practice profile template that the ai-governance-legal plugin's cold-start-interview skill fills in, the Company profile section has an AI role field with three options: Builder, Deployer or Both, along with what that role means for the specific company. Two further fields are completed where applicable. The builder profile covers the type of AI built, customer segments, whether models are trained or fine-tuned, and whether AI makes consequential decisions. The deployer profile covers the AI tools in use, where AI touches the product or operations, and who owns the vendor relationship. The plugin is part of Anthropic's claude-for-legal repository.